Managed Agents support in Anthropic SDK middleware carries the status Beta and covers all models. Three platforms offer it:

- Claude API
- Claude Platform on AWS
- Claude Models on Google Cloud (Anthropic managed)

Middleware here means your own code, run by the SDK before a request is sent and after its response arrives. With Managed Agents, it runs on the calls your SDK client makes to the Managed Agents API and doesn't see the model calls an agent makes in its loop. On the same three platforms, middleware for the Messages API is Available rather than Beta.